Ten minutes before sending a churn chart to leadership, a product manager at a subscription software company wants a quick final review and is unsure what to look for.

The data-visualization skill in Anthropic's Data Analyst plugin ends with an accessibility checklist meant to be run before sharing a visualization. It has six items:

1. The chart works without color, because patterns, labels, or line styles differentiate the series.
2. Text is readable at standard zoom level.
3. The title describes the insight, not just the data.
4. Axes are labeled with units.
5. The legend is clear and positioned without obscuring data.
6. The data source and date range are noted.

For the third item, the skill's typography advice gives an example: "Revenue grew 23% YoY" beats "Revenue by Month". That advice also places the date range and data source in the subtitle, which handles the sixth item.